Not every task belongs to a client. A practice group leader wants to think through the firm's general approach to AI vendor reviews, but the tool is still pointed at the engagement he handled yesterday. In the ai-governance-legal plugin of Anthropic's claude-for-legal repository, the matter-workspace skill has a subcommand for detaching from any active matter (the engagement folder currently in use) and working at practice level only:

```
/ai-governance-legal:matter-workspace none
```

This sets the `Active matter:` line in the practice-level CLAUDE.md, the file holding the practice profile, to `none — practice-level context only`. The skill tells Claude to confirm this with the user. Because that one line is the single source of truth for which matter is active, editing it is what detaches him from yesterday's matter.